Cache diagnostics on the Claude API compares two consecutive requests and reports the earliest divergence only. The `cache_miss_reason` in the response's `diagnostics` field is therefore a single finding, not a list of everything that changed. The reported cause should be fixed first, because later divergences might be hidden behind it and go unmentioned for as long as the earlier one remains.